**`SKILL.md` for custom Claude Code skills**

A `SKILL.md` file is what a Claude Code user adds in order to build a skill of their own. It goes in a folder under `.claude/skills/`, with the skill's name in place of `<name>`:

```
.claude/skills/<name>/SKILL.md
```

Custom skills created this way exist in addition to the bundled skills that ship with the Claude Code CLI, such as `/simplify` and `/loop`.